# Feasibility review of three product requests for an advisor-backed assistant

The product under review is a coding assistant on the Claude Messages API. Its executor model, `claude-sonnet-5`, writes the code and consults the advisor model `claude-opus-5-6` through the advisor tool (beta, header `advisor-tool-2026-03-01`).

**Request 1: show the advisor's plan in a side panel.**
*Verdict: needs a different advisor.* With `claude-opus-5-6`, advice arrives as an `advisor_redacted_result`, and the application can't read its `encrypted_content`. Five advisor models return readable `text` in an `advisor_result`: Claude Opus 4.8, Claude Opus 4.7, Claude Opus 4.6, Claude Sonnet 5 and Claude Sonnet 4.6. Every other advisor encrypts. Setting the tool's `model` to `claude-opus-4-8` makes the panel possible, and advisor calls are then billed at that model's rates.

**Request 2: keep the panel when users pick another executor.**
*Verdict: can't be promised.* Advisor and executor have to form a valid pair. The panel works only where the chosen executor accepts a plaintext advisor, and some executors accept nothing but advisors that return encrypted advice. The interface needs a state in which the panel is unavailable.

**Request 3: display the question that the executor sent to the advisor.**
*Verdict: no such data.* The block that records a call looks like this:

```json
{"type": "server_tool_use", "id": "srvtoolu_abc123", "name": "advisor", "input": {}}
```

Its `input` is empty on every call, which means the executor passes nothing to the advisor through it. The executor signals only the timing, and the server builds what the advisor reads from the transcript. The assistant can show that a consultation took place and where it fell in the response.